Dropping async tools from a Claude Messages API conversation takes two edits: each async call becomes an ordinary call with a single final result, and the wait tool leaves `tools`. Two situations call for this. In an organization with HIPAA readiness enabled, async tools can't be used, and the 400 error is `not available for HIPAA-configured organizations`. With a model that lacks support, a developer makes these edits to keep the model or else picks a model that supports async tools; that 400 error is `does not support async tools`.